# `Your Claude session has expired. Sign in again to continue (claude auth login).`

Claude Code lists this message among its configuration warnings. It says that your Claude session is no longer valid because it expired, and it puts the recovery command in parentheses. Run that command to sign in again, and you can continue:

```bash
claude auth login
```